To turn eval results into a report in `/claude-api build-eval`, point a Node script at `.claude/hillclimb/<flow>/`. The full builder is preferred, but it may not be on disk, so the shell snippet checks for it first and otherwise switches to the lite one:

```bash
R="<base directory>/shared/evals/report"
B="$R/build-report.mjs"; [ -f "$B" ] || B="$R/build-report-lite.mjs"
node "$B" .claude/hillclimb/<flow>/
```

Fill in `<base directory>` with what the skill prints at load time as "Base directory for this skill". The two scripts involved are `build-report.mjs` (full) and `build-report-lite.mjs` (lite).